`default` is a valid workspace value in a Claude Managed Agents Console link, `https://platform.claude.com/workspaces/{workspace}/agents/sessions/{session.id}`, under one condition: the API key belongs to the organization's Default workspace. Keys from any other workspace need that workspace's ID in its place. Code cannot read the ID from the session create response, which has no workspace field. Copy it from the Console URL bar or store it as a config value next to the API key.